An academic publisher's citation assistant already runs on `claude-fable-5-1`. Editors now want it to open journal websites and confirm that cited articles exist, and the maintainer would prefer not to change models just to add that.

No change is needed. The browser and computer toolsets in Anthropic's Python and TypeScript SDKs (beta) let Claude work in a web browser or on a desktop, and `claude-fable-5-1` is a supported model. Six Fable and Mythos models are supported in total. The Fable ones are `claude-fable-5-2`, `claude-fable-5-1` and `claude-fable-5`. The Mythos ones are `claude-mythos-5-2`, `claude-mythos-5-1` and `claude-mythos-5`.

In Python, the maintainer sets `model="claude-fable-5-1"` in `client.beta.messages.tool_runner(...)` and passes a driver instance, the object that operates the browser, with `tools=[browser]`. The runner does not close that driver, so the code must close it when finished.